**Four beliefs about long Claude conversations, checked against Anthropic's measurements**

Prompt caching on the Claude Messages API lets a request read an already-cached prefix instead of writing it again. Each belief below concerns changing something partway through a conversation.

*"Every effort change empties the cache."* False. On October 20, 2026, Anthropic changed effort per message on Claude Fable 5.1, Claude Opus 5.5, Claude Sonnet 5.5, and Claude Haiku 5.5, with the 5-minute cache and adaptive thinking. The request read all 101,000 tokens of the conversation and wrote nothing, the same result as a request with no change.

*"A new beta header breaks the cache."* It did not in the October 21, 2026 test. A first per-message effort change may introduce a beta header, and requests that introduced one read everything previously cached in 54 of 54 trials. Conversations held 5,000 tokens on those four models and 100,000 tokens on all except Claude Fable 5.1. A system message with no beta header read everything in 15 of 15 trials.

*"A system prompt edit can only cost money."* False. When the request also returns an earlier thinking block, prefix checks on thinking blocks can produce a 400 error on the Claude API for all four models. The October cost tests had their edits accepted with `prefix_mismatch_behavior` unset, and the API let the failing thinking blocks through.

*"The request that triggers compaction is a cheap place to reconfigure."* False in a six-session test on Claude Sonnet 5, run August 25, 2026 with the 5-minute cache. Compaction summarizes a long context once it passes a token trigger. Switching effort and adding a tool on the triggering request made the summarization pass write 81,000 tokens to the cache rather than read them. The pass cost $0.21, compared with $0.04 when the changes came on the first request after compaction.